Dr. Okafor, a principal investigator, wants to explain to her team what happens between handing over their background research and receiving a first draft of the protocol's opening sections.

They use the clinical-trial-protocol skill for Claude Code in Anthropic's `anthropics/healthcare` repository, and the stage in question is its Step 2 subskill, Clinical Protocol Foundation. It works in order. It reads the intervention metadata and the clinical research summary, then the NIH template and shared guidance. Next it generates a formal title page with regulatory identifiers and synthesizes content for Sections 1-6 that is specific to the intervention being studied. It writes this foundation, the title page plus Sections 1-6, to a newly created waypoint file, which is the skill's saved output for a step. Finally it creates a protocol metadata tracking file.